**Our AI scanner turned up a pile of possible bugs in an open-source library we depend on. Can we just forward them all to the maintainers?**

Anthropic advises against that. In its article "Preparing your security program for AI-accelerated offense," Anthropic says a vulnerability report should go upstream, whether to an open-source project, one of your dependencies or a vendor, only when a human has verified it and is willing to put their name on it. The reasoning is that open-source maintainers already receive large volumes of low-quality automated reports, and many have started ignoring anything that looks AI-generated. Have someone confirm each finding first, and send only the ones that person will sign.